An IT administrator at a logistics firm keeps a spreadsheet of every add-on the company connects to its AI assistant. For each one, he records the exact names of the actions it offers. The people team has just asked him to add their personality coaching service to the sheet.

The service is Cloverleaf, and its plugin for Claude provides six tools. The Claude marketplace listing names them as follows:

```
fetch
fetchUserPersonalityDynamicsPairs
renderCoachingFocus
renderRelationshipDynamics
search
startCoachingPlan
```

He copies the six names exactly. For the description column, he uses the features the Cloverleaf listing states: searching the organization and opening a colleague's personality and coaching profile, showing relationship dynamics between two to four people as an interactive card, and starting an ongoing Cloverleaf coaching plan in one click.